**Q: If we turn on Salesforce in Claude, could a junior rep see records they normally can't, or have Claude edit things without anyone noticing?**

The plugin doesn't widen anyone's view. With Salesforce in Claude, Claude signs in as each user's own Salesforce account and sees only what that user's existing Salesforce permissions already allow. A record hidden from the junior rep in Salesforce stays hidden when they work through Claude.

For edits, Claude by default asks the user to approve each proposed change before it's written to Salesforce, so the rep reviews an update before it lands. Salesforce in Claude is a Salesforce-built plugin in beta on all paid Claude plans, available to organizations that Salesforce approves through its beta sign-up.